**Reference: Close MCP Server Tools, Arranged by Subject**

The Close MCP (Model Context Protocol) server gives Claude access to Close CRM. Its Claude marketplace listing names 24 tools, sorted here by the subject that appears in each name.

**Leads.** Six tools carry the word lead: `fetch_lead`, `lead_search`, `fetch_lead_status`, `find_lead_statuses`, `fetch_lead_smart_view` and `find_lead_smart_views`.

**Contacts.** One tool is named for contacts, `fetch_contact`.

**Opportunities and pipelines.** This group has five members: `fetch_opportunity`, `find_opportunities`, `fetch_opportunity_status`, `fetch_pipeline_and_opportunity_statuses` and `find_pipelines_and_opportunity_statuses`.

**Activities.** The only tool named for activities is `activity_search`.

**Message templates.** Email and SMS templates have two tools each. For email they are `fetch_email_template` and `find_email_templates`, and for SMS they are `fetch_sms_template` and `find_sms_templates`.

**Scheduling links and workflows.** Each has a single find tool, namely `find_scheduling_links` and `find_workflows`.

**Search tools with no record type in the name.** These are `perform_search` and `paginate_search`. Together with `lead_search` and `activity_search`, they bring the number of search tools to four.

**Remaining entries.** The list also includes `org_info`, `org_users` and `mcp.read`.

Counted by naming pattern, the same 24 tools divide into nine fetch tools, eight find tools, four search tools and the three remaining entries. Leads, contacts, opportunities and activities, which the listing gives as examples of the data that Claude can read based on the user's Close permissions, each have at least one tool named for them.